Guided sessions in a meditation app are written by Claude Opus 5.6 and spoken by a synthetic voice that can't handle trailing dots. The developer's fix so far is a shouted rule in the prompt:

```text
NEVER use ellipses
```

Adding the reason works better than the bare command. Context or motivation behind an instruction tells Claude more about the developer's goals and helps it deliver more targeted responses. Current models (Claude 4.6 and later, and Claude Haiku 4.5) can also generalize from the explanation. The more effective version reads:

```text
Your response will be read aloud by a text-to-speech engine, so never use ellipses since the text-to-speech engine will not know how to pronounce them.
```

The first prompt names a forbidden mark and nothing else. The second tells Claude that the text is destined for speech and why the mark causes trouble there.